The Railway plugin for Claude Code ships with a built-in hook that auto-approves Railway CLI commands and Railway API commands. Because of this hook, the user does not have to confirm each command by hand. The auto-approval has a limit: destructive actions still require the user's explicit confirmation before they go ahead.